**`settings.json` and Claude Code's data opt-out variables**

`settings.json`, the Claude Code settings file, can hold all of the environment variables that control telemetry, error reporting, feedback and surveys. Among them are `DISABLE_TELEMETRY` for usage metrics, `DISABLE_ERROR_REPORTING` for error reports, `DISABLE_FEEDBACK_COMMAND` for `/feedback` reports, `CLAUDE_CODE_DISABLE_FEEDBACK_SURVEY` for session quality surveys and `CLAUDE_CODE_DISABLE_NONESSENTIAL_TRAFFIC` for all non-essential traffic at once. Any of them can be checked into the file.